A Google Drive file that you can't view in Drive stays out of Claude's reach, and so does content from a service you never added and authenticated to yourself. Even permitted data from an authenticated connector is accessed only when it is potentially relevant to what you searched for. These three boundaries define what Claude can access in the enterprise search project, known as "Ask Your Org," on Team and Enterprise plans.